A million dollars in revenue was being generated by an AI-powered staffing platform that took five months to build, Anthropic reports in a customer case study. Its builder, Alan, was a founder without a technical background whose goal was to fix healthcare staffing. He made the platform on Lovable, the Claude-based product that lets users create apps by describing them in plain language.